**Q: We're still on Airflow 2 and keep putting off the upgrade. Can a Claude plugin help us get to version 3, and what is the help based on?**

Astronomer Data Agents, a plugin in the Claude marketplace for Apache Airflow and Astronomer, covers this upgrade. Its listing describes a guided Airflow 2-to-3 migration path powered by automated Ruff linting rules, meaning automated code checks run with the Ruff linter. To start, the listing suggests the prompt "Migrate my Airflow 2 DAGs to Airflow 3", where DAGs are the pipeline definitions in your Airflow project. The plugin's skills are invoked automatically from prompts, or you can trigger them directly.